**Do the rows in the options table stand for test runs or for levers? I've inherited a half-finished Claude API latency report and can't tell.**

They stand for levers. The options table of a measured latency search, the kind that weighs many changes on an eval, has one row per lever looked at, under this header:

```
Option | What it moves | Status | Result: seconds, quality, cost | Note
```

"Looked at" includes levers that never ran, which appear with the status "not tried" and a reason. The Note column has two defined jobs: it says which route measured the lever, and it says what a trade gives up. Configurations, meaning combinations of model, effort and thinking, are shown separately in a plot or table under the report's results.